Tool names in Claude Code's `permissions.deny` rules accept glob patterns. The rule `"*"` denies every tool, and `"mcp__*"` denies every MCP tool. One tool is treated differently: Claude Code ignores a deny rule for the `EndConversation` tool as long as any other tool is still available to Claude. This example blocks all MCP tools:

```json
{
  "permissions": {
    "deny": ["mcp__*"]
  }
}
```